**Case study: logs that lacked the CloudTrail identifier**

A company ran a Python chat service and a Java back-office service on Claude Platform on AWS. When an operations engineer needed to find one request in CloudTrail, the logs offered only values that began with `req_`.

The Python service had logged this way:

```python
message = client.messages.create(
    model="claude-sonnet-5",
    max_tokens=1024,
    messages=[{"role": "user", "content": "Hello, Claude"}],
)
print(f"Request ID: {message._request_id}")
```

The code was correct for its purpose. In the Anthropic Python SDK, `_request_id` on a response object, like `request_id` on an SDK error, holds the Anthropic request ID. Responses on Claude Platform on AWS carry two IDs, however. The primary one is the AWS request ID in the `x-amzn-requestid` header, which CloudTrail indexes and which is the right key for CloudTrail lookups.

Reading that header takes the SDK's raw-response accessor, the mechanism for reading response headers. The Python team switched its logged calls to `with_raw_response` and recorded both values.

The Java team had less to change. Its SDK already delivers a successful call's request ID through `.withRawResponse()`, so the service added `x-amzn-requestid` to the headers it read, along with `anthropic-organization-id` and `anthropic-workspace-id`. Its error path kept using `requestId()` on the SDK error.

The engineer then noted the equivalents for future services. The accessor is `WithRawResponse` in C#, `option.WithResponseInto()` in Go and `->raw` in PHP. SDK errors expose the Anthropic ID as `RequestID` in C# and Go and as `getRequestID()` in PHP.